**The `env` block of the sample `ant apply` GitHub Actions job sets rule, organization and service account IDs, but no workspace. Missing variable?**

Nothing is missing, provided the federation rule is scoped correctly. With Workload Identity Federation, the job exchanges its GitHub identity token instead of using a stored Claude API key. When the rule is enabled for a single workspace, that exchange doesn't need a workspace ID.

Choose the workspace recorded in `claude-lock.json`, the lockfile that the `ant` CLI writes on your first apply. Any other choice fails, because `ant apply` refuses credentials that resolve to a different organization or workspace than the lockfile names.